Voice dictation is a feature of the Claude Code CLI that turns speech into prompt text. Words are transcribed live into the prompt input, which means one message can contain both dictated and typed parts. The `/voice` command enables it. Two modes are available: in hold mode you keep a key pressed while you speak, and in tap mode you tap once to start recording and tap again to send.

```
/voice
```